**I assumed every `claude_insights_attribution_setting_updated` event was a real change, but I have one with the same value before and after. Is that a bug?**

No, that is expected. The Compliance API records every write to the Smart Reports attribution setting, the organization setting that allows reports to be opened with findings attributed to identified members. If an organization admin writes the value that the setting already had, an event is still recorded and its two values match.

`previous_value` holds the setting immediately before the write, and `current_value` holds it immediately after. To detect an actual change in results from `GET /v1/compliance/activities`, compare the two fields. Both are optional, nullable booleans, so your comparison also needs to handle a missing or null value.